A climate researcher, Ingrid, launches simulations through a Model Context Protocol (MCP) server, and each one runs overnight. Her client checks on the job repeatedly for hours, and she asks her developer whether the server could announce a status change instead.

MCP tasks, as introduced by SEP-1686 (created 2025-10-20), track a request by task ID, and the proposal focused on client-driven polling. In that design, the client asks for status with `tasks/get`. Server-initiated notifications for task state changes appeared only as future work. The proposal noted that they would be particularly valuable for operations taking hours or longer, where continuous polling becomes impractical.

Ingrid's developer therefore can't rely on SEP-1686 for push updates about state changes. It is a historical record that omits later protocol changes, so the current MCP specification determines what is available now.